# Design note: one way out for Claude Code runners

**Context.** Our self-hosted Claude Code runners send session traffic through a self-hosted Agent Proxy, which is in public beta. The outbound network rule that we apply to the runners is the runner egress rule.

**Decision.** The runner's user may open connections only to the proxy's address on its port. It gets no DNS, which means that Anthropic API calls pass through the proxy too, and each runner has a hosts entry for the proxy's host. In the example nftables rule for a Linux VM, these are among the lines that apply to the runner's user:

```text
meta l4proto { tcp, udp } th dport 53 reject
ip daddr <proxy-ip> tcp dport 8443 accept
```

**Scope.** We cover IPv4, IPv6 and the runner itself, and we restrict inbound connections to the runner too.

**Local paths.** Loopback stays allowed, but a local DNS resolver or another local service that forwards traffic does not. The same limit holds for Unix sockets: nothing that the runner's user can connect to may forward traffic or run actions for it. On VMs we look beyond `/run` and `/tmp` for socket files that the user can write to, and we read `/proc/net/unix` for listening sockets with a name but no file. Any service found that way that forwards traffic or acts for the user is stopped or moved.

**Planning item.** We still need a plan for traffic that skips the proxy. It has to address four things: the orchestrator that starts on-demand runners, its `spawn-runner` hook, lifecycle hooks, and pushes that the runner makes with our own git credentials.